Tseha (Tseha.io), which delivers an organization's development standards to Claude and is listed in the Claude marketplace, provides component updates. Its listing defines these as two things: breaking changes between package versions, and migration guidance between package versions. Component updates sit alongside the components, design tokens, development standards and package definitions that Tseha also supplies.